**Q: Key isn't tied to one workspace. PHP. What are my options for saying which workspace a Claude API request belongs to, and can they be combined?**

The Claude API PHP SDK gives you two. Pass `workspaceID:` on each `create()` call, or register a middleware (a function that can alter each outgoing request) that sets the `anthropic-workspace-id` header for the whole client:

```php
use Anthropic\Client;
use Psr\Http\Message\RequestInterface;
use Psr\Http\Message\ResponseInterface;

$workspaceMiddleware = function (RequestInterface $request, callable $next): ResponseInterface {
    if (!$request->hasHeader('anthropic-workspace-id')) {
        $request = $request->withHeader('anthropic-workspace-id', 'wrkspc_...');
    }

    return $next($request);
};

$client = new Client(requestOptions: ['middleware' => [$workspaceMiddleware]]);
```

They combine well. A `workspaceID:` on a call wins over the middleware's header, so the middleware can hold your default while individual calls override it.